Sofia, an engineering lead, is asked why Claude Code refused a command without asking her teammate. The `claude_code.tool_decision` OpenTelemetry event, which records tool permission decisions, shows `decision` as `"reject"` and `source` as `"config"`.

That value means the call was decided without prompting. The possible deciders are project settings, allow or deny rules in personal settings, enterprise managed policy, the `--allowedTools` or `--disallowedTools` flags, the active permission mode, the auto mode classifier, a session grant from an earlier prompt in the same interactive CLI session, or the tool being inherently safe. From v2.1.336, an Agent SDK `canUseTool` callback or `--permission-prompt-tool` tool answering with `decisionClassification: "config"` also counts. A failed permission prompt request reports `"config"` too.

The value doesn't say which one matched, and no `tool_decision` attribute names the rule or setting that refused the call. Sofia has to inspect the settings and flags herself.